# Briefing: `admin` and `master` in Zoom's Summary, Archiving and Number Management Scopes

**Subject.** Several of Zoom's classic OAuth scopes (named permissions for an app) include the word `admin` or `master`. This briefing covers three such groups, as documented in the classic scopes reference of the Zoom plugin for Claude. The plugin is partner-built and lives in `anthropics/knowledge-work-plugins`, and its reference cites Zoom's developer docs.

**Meeting summaries.** Three scopes are listed, each with one more API than the last.

- `meeting_summary:read` ("View your meeting summaries") is limited to Get a meeting or webinar summary.
- `meeting_summary:read:admin` ("View all user meeting summaries") has that API plus List an account's meeting or webinar summaries.
- `meeting_summary:master` ("View and manage sub account's user meeting summaries") has both of those plus Delete a meeting or webinar summary. Neither read scope includes deletion.

**Local archiving.** The API Get a meeting's archive token for local archiving is associated with `meeting_token:read:admin:local_archiving`. The scope's description is "View local archiving meeting token information".

**Number Management.** Among the scopes in this group, `number_management_numbers:read:admin` lets an app view all phone number detail in "Number Management". Managing that detail is the purpose of `number_management_numbers:write:admin`. The scope `number_management_numbers:read:master` is described as viewing and managing a sub account's phone number detail.

**Pattern.** Both `master` scopes named here refer to a sub account in their descriptions, and both descriptions open with "View and manage". The `admin` scopes in these groups make no mention of sub accounts.